**I've run paid social for years, and what I mostly care about is diagnostics. Does Meta Ads by OG report anything useful, or does it only create ads?**

It reports as well. The Claude marketplace listing for Meta Ads by OG: Facebook & Instagram Ads, a plugin that connects a Meta ad account to Claude, names three kinds of reporting and checking. First, it provides live performance reports broken down by age, country and placement. Second, it shows where ads cost more or were rejected. Third, it checks your Meta Pixel. These are the listing's own claims about the plugin, and they appear alongside its features for creating campaigns, ad sets and ads on Facebook and Instagram.